Several Claude Managed Agents (beta) sessions can share one set of grading criteria. Write the criteria in Markdown, each explicit and gradeable on its own, upload the file once through `client.files.upload(...)`, and reference its ID. In Python, with `rubric` as the uploaded file:

```python
{
    "type": "user.define_outcome",
    "description": "Build a DCF model for Costco in .xlsx",
    "rubric": {"type": "file", "file_id": rubric.id},
}
```

Inline text also works, as `{"type": "text", "content": ...}`. In either form, the criteria go in the required `rubric` field.